**What do the technical people at IG Group use Claude for?**

Anthropic's case study on IG Group, the online trading and financial services company, describes Claude helping with coding and query generation in technical departments. Analysts rely on it to write SQL queries and to automate routine data processing tasks. Technical teams apply it to quality assurance (QA). IG Group's development teams reported that Claude helps expedite their QA processes "to an unprecedented speed." That phrase is the development teams' own assessment as given in the case study.